`TOOLS.md` is the file in a binder-gauntlet working folder that records the exact invocation of each design and prediction tool on the user's own machine or in the user's image. It starts as a copy of `TOOLS.md.example` from Anthropic's `life-sciences` repository:

```bash
cp ~/life-sciences/binder-gauntlet/TOOLS.md.example TOOLS.md
```

The binder-gauntlet step catalogue, `steps.md`, relies on this file: its commands are written generically on purpose, and nothing in it is a real flag of any tool.